**Organization's optional plugins in the automatic copy**

The automatic copy of earlier third-party sessions in Claude Desktop on 3P re-enables your organization's optional plugins that you had turned on. This applies when a plugin comes from the organization's plugins directory or from a marketplace hosted at the address of its gateway or bootstrap server. Claude Desktop 2.42304.0 or later extends this to other marketplaces, such as a git repository, as long as the administrator offers that marketplace from the same repository or URL as before.